**Different teams here run on Haiku, Sonnet and Opus. Which one should be the reference model for Agent Skill evals?**

Don't pick a single reference model. The effectiveness of an Agent Skill varies by model, so a passing result on one doesn't establish a passing result on the others. Require testing across the models that your organization uses. Since your teams use Haiku, Sonnet and Opus, that means running each Skill's evaluation suite (its 3–5 representative queries) on all three before you approve it for production. The requirement is tied to what you actually use: an organization that runs only two of those models tests on those two.